**Can I authenticate the `ant` CLI through my browser rather than pasting a secret into the shell? And where do the credentials end up?**

Yes. The browser route for `ant`, the Claude API's command-line tool, is one command:

```bash
ant auth login
```

It opens a browser-based OAuth flow against the Claude Console. When the flow completes, the resulting credentials are stored locally on your machine, and the CLI uses them when it calls the Claude API from then on, for example in `ant messages create`. On a host that has no browser, other authentication options exist, including an API key and Workload Identity Federation. If you sign in inside Windows Subsystem for Linux (WSL), run your code there as well so that it finds the sign-in.